`NO_PROXY` tells Claude Code which requests should bypass the proxy. Its value is a list, written with either spaces or commas between the entries, and a single `*` makes every request skip the proxy.

```bash
# Space-separated
export NO_PROXY="localhost 192.168.1.1 example.com .example.com"
# Comma-separated
export NO_PROXY="localhost,192.168.1.1,example.com,.example.com"
# Bypass the proxy for all requests
export NO_PROXY="*"
```

As with other shell exports, set `NO_PROXY` before launching Claude Code.